The `cold-start-interview` skill in the `legal-builder-hub` plugin separates two states of an MCP connector. One listed in `.mcp.json` is *available*, and one that is actually responding is *connected*. Claude is told to report findings in this form:

```
✓ [Integration] — connected (tested)
⚪ [Integration] — configured but not verified. Open your MCP settings to confirm.
✗ [Integration] — not found. [Feature] will fall back to [manual alternative]. [How to connect.]
```

The ✓ requires a successful response from a simple MCP tool call such as a list or search. Configuration alone never earns it, and ⚪ is used when testing isn't possible.